*A sister team with its own Claude API organization has spare credits. An API key is an API key, so can I borrow theirs to replay our Claude Sonnet 5.5 logs?*

Not for a preserved-thinking test. The replay is meant to show whether your harness edits conversation history and thereby invalidates thinking blocks, which Claude Sonnet 5.5 binds to the conversation that produced them. A capture replayed with another organization's key is not diagnosed, so the run would spend their credits and teach you nothing about your code.

Use a key from the same organization that produced the capture. The ideal setup is a dedicated key or a dedicated workspace inside that organization.